**Finance wants to know how to price this. Our requests run on Claude Sonnet 5 with an Opus advisor attached. Is everything charged as Sonnet, since that's the model on the request?**

It isn't. With the Messages API advisor tool (beta header `advisor-tool-2026-03-01`), each advisor call is billed at the rates of the model named in the tool's own `model` parameter. If the request's top-level model, called the executor, is `claude-sonnet-5` and the tool names `claude-opus-5-6`, the consultations are charged at `claude-opus-5-6` rates, while the bulk of token generation happens at executor rates.

Before swapping the advisor to change costs, remember the other rule on that parameter: the advisor model must form a valid pair with the executor. `claude-sonnet-5` with `claude-opus-5-6` is one such pair.